**Questions and answers on the CoCounsel Legal connector for Claude**

**Which CoCounsel Legal capability does the connector offer at launch?**
It launches with Westlaw Deep Research, which CoCounsel Legal subscribers can run inside Claude to receive cited legal research reports. The plugin's README says that the connector will expand to additional CoCounsel Legal capabilities over time.

**What does a typical request look like?**
The README gives three example use cases on one topic. The first asks how California courts have treated non-compete agreements for executive employees since 2020. The second comes afterward and asks to retrieve the full report from that California research. The third is a follow-up that asks how Texas law differs on executive non-competes over the same period.

**Can it pull up the complete text of a particular document?**
That is not an intended use. Retrieving the full text of a specific document is listed among the requests that the plugin is not meant for.

**Can it summarize one code or one treatise?**
The plugin is not meant for summarizing what a specific statute, regulation or treatise says on its own. Two requests illustrate the excluded type: "what does the California Evidence Code say about hearsay?" and "what does Wright & Miller say about Rule 11?" A question about how a statute or regulation is being interpreted and applied is a different kind of request, and the plugin does suit it.